Later messages in a support ticket often carry context that alters how the ticket should be assessed. A category chosen after only the first message can therefore differ from the one the whole thread supports. To account for this, the entire ticket is read first and categorized afterward. That order of work is listed as a best practice in `/ticket-triage`, the triage skill of the customer-support plugin that Anthropic publishes in its anthropics/knowledge-work-plugins repository.